Career Signals is a data scope in the Find Your Great connector, one of six categories that a user can let Claude read by granting it on the consent screen. It covers evaluations, scores against the user's level, and the reasoning behind them. Written day/week/month summaries also fall under Career Signals, along with the dated evidence that each score rests on.